**Offering Claude the memory tool only in memory runs**

Baseline, clearing and compaction sessions in the Claude Cookbook's context engineering notebook give Claude just three research tools: `search_files`, `read_file` and `record_finding`. A fourth tool, for notes that persist across sessions, joins the list under one condition: a `memory_handler` is passed to the Python function `run_research_session`. When that argument is left as `None`, the list stays at the base tools. The entry that gets added is the Claude API memory tool spec, named `memory` with the type `memory_20250818`.

```python
if memory_handler is not None:
    tools.append({"type": "memory_20250818", "name": "memory"})
```